**Q: I assumed the AGRI connector only dealt with day-to-day records, and that lists like employees or warehouses were out of Claude's reach. Is that right?**

No, those lists are within reach. AGRI is a cloud farm-management platform, and the Claude marketplace listing for the agri-mcp.tcit.cl connector says Claude can maintain its catalogs. The listing names seven: employees, products, providers, paddocks, warehouses, cost centers and task types. So besides creating labor tasks or registering harvest tags, you can ask Claude to look after these catalogs, for example by adding a new provider or paddock. Such changes run with the permissions of the connected AGRI user and stay within that user's tenant.